Priya runs the build pipeline at a small game studio, and a colleague has left her an AI agent hosted on AWS. She wants to know what she can learn, from her Terraform code, about how three of its tools are set up.

The Anthropic Terraform provider, which is in public beta, offers the `anthropic_beta_bedrock_agent` data source. It retrieves a Managed Agents agent on Amazon Bedrock, and its only required argument is `agent_id`. Under `tools.agent_toolset_20260401.configs`, the `glob`, `grep` and `read` configs each expose exactly two attributes:

- `enabled` (Boolean)
- `permission_policy` (Attributes), the permission policy for tool execution

For `grep`, the schema paths are `tools.agent_toolset_20260401.configs.grep.enabled` and `tools.agent_toolset_20260401.configs.grep.permission_policy`, and `glob` and `read` follow the same pattern. Both attributes are read-only, so Priya can inspect them through this data source but cannot set them there. Both `tools` and `configs` are attribute lists.